An infrastructure manager wants to keep a noisy test-environment channel out of the material an assistant learns from, and wants to know what she will get back. In Anthropic's On-Call Kit (anthropics/oncall-kit), the Mine phase of setup starts with a scope-consent message that states exactly which sources Claude will read, and exclusions are honored. She can drop that channel there. The phase closes by delivering the team's failure classes, playbook drafts tagged with provenance, a seeded `lessons.md`, an alert-coverage report, and any routing conflicts or bus-factor findings. A provenance tag says how many incidents back a claim, for example `(seen 2×, unverified)`. Every one of these outputs is a proposal; nothing is installed during Mine.